**Blocking a connector that the directory has stopped showing**

When the connector directory no longer shows a connector to a Claude Enterprise organization, the way to block that connector is to deny its Connector Request with `block`. The direct blocking call does not work in this case and answers `404`, because it is limited to connectors that the directory lists and shows to the organization. That direct call is the Claude API's Set Connector Request Block endpoint, part of the Connectors API, which is in beta.